Fewer interruptions with oversight maintained is the result that Anthropic claims for a safeguard it introduced after the pilot of its browser extension. The safeguard reviews each consequential action, such as submitting a form, against what the user first asked for and blocks mismatches. It is the separate check on Claude's own actions in Claude in Chrome, used with "automatically approve".